A car wash chain wants Claude's discount tool to run only on weekdays, so its Go developer takes control of the loop for conditional execution. A manual loop in the Anthropic Go SDK has four duties: define tools with `ToolParam`, check `StopReason` on each response, execute the tools, and feed `tool_result` blocks back.

```go
discountTool := anthropic.ToolParam{
    Name:        "apply_discount",
    Description: anthropic.String("Apply a discount to a wash"),
    InputSchema: anthropic.ToolInputSchemaParam{
        Properties: map[string]any{
            "percent": map[string]any{"type": "integer"},
        },
    },
}
tools := []anthropic.ToolUnionParam{{OfTool: &discountTool}}
```

Requests go through `client.Messages.New` with `Tools: tools`, and each response joins the history via `resp.ToParam()` before tool calls are processed. One exception applies if the chain adds async tools. The SDK's beta tool runner, its automatic loop, doesn't support them, so they need a manual loop too, but one that follows the async-tools pattern instead of this standard loop.